**Q: I don't want the plan sidebar in Claude Code. How do I get the old plan mode behavior back, either once or for good?**

For a single session, launch Claude Code with the flag:

```bash
claude --permission-mode plan
```

For every session, turn the sidebar off. Open a session that has the sidebar, run `/plugin`, search the **Built-in** tab for the `cc-plugin-plan` mod, and disable it. After that, `/plan` and `Shift+Tab` enter plan mode again.

The sidebar exists in Claude Code v2.1.346 or later, in sessions that start in fullscreen mode in a terminal at least 110 columns wide. The difference matters because the sidebar leaves your current permission mode in place, so Claude can edit while planning if that mode allows it.